**Questions to Ask Before Adding the Railway Connector to Claude**

*What can the connector reach?*
The Railway connector, offered in the Claude marketplace, lets Claude work in a user's Railway workspaces. Its reach matches that of the user's own Railway account: everything is scoped to the projects and workspaces that the account has access to.

*Is there a check before something destructive happens?*
There is. Destructive actions require explicit confirmation before they proceed.

*Can Claude put a page on the web through it?*
The marketplace listing says that Claude can publish self-contained artifacts via Railway Functions, and it claims that this takes seconds. A diagram, a static page or a React component would each qualify. The destination is a public URL.

*Does it handle feature flags?*
Four tools cover them: `get-feature-flag`, `set-feature-flag`, `list-feature-flags` and `delete-feature-flag`.

*What is the full set of tools?*
The connector has 16 in total, shown here in alphabetical order:

```
accept-deploy
create-deployment
create-project
delete-feature-flag
deploy-artifact
get-feature-flag
get-logs
get-status
list-deployments
list-feature-flags
list-projects
list-services
railway-agent
redeploy
set-feature-flag
whoami
```

One entry on that list differs from the others in kind. The `railway-agent` tool is a conversational bridge to Railway's own infrastructure agent, and the connector includes it for complex operations that involve multiple steps.